**Raise the cap or continue with partial guidance?**

Deciding this takes two readings from a Messages API response that used the beta advisor tool (`advisor_20260301`) with `max_tokens` on its definition. How near each consult came to the limit is the `output_tokens` value of its `advisor_message` entry in `usage.iterations`. Whether a consult was actually cut is shown inside the `advisor_tool_result` block, and this works for any advisor model, including encrypted advice whose `content` looks like this:

```json
{
  "type": "advisor_redacted_result",
  "encrypted_content": "EqQBCkYIBRgCIiQ3YTAwMjY1Mi1mZjM5LTQ1NGUtODgxNC1kNjNjNTk1ZWI3Y...",
  "stop_reason": "max_tokens"
}
```

The field to test is `stop_reason`.